The text editor tool on Claude Platform, the Anthropic-defined tool that lets Claude view, create and edit text files, is eligible for zero data retention (ZDR). That eligibility comes with a condition: restrictions apply to Covered Models. The tool itself is client-side, so its file operations run in the developer's environment.